Marisol runs a two-person studio that builds software for online tutoring companies. A client wants video chat inside its lesson portal, and she doesn't want to spend her time designing mute buttons, participant lists and video grids.

The Zoom Video SDK UI Toolkit addresses this. It is a pre-built, low-code video chat UI powered by Zoom Video SDK, and it supplies ready-to-use video components so that a developer does not have to build the interface from scratch. It is available for Web, iOS and Android.

Marisol can read about it in the partner-built Zoom plugin for Claude, kept in Anthropic's knowledge-work-plugins repository on GitHub. The plugin's video-sdk skill carries a reference on the toolkit at `partner-built/zoom-plugin/skills/video-sdk/references/ui-toolkit.md`, which describes it as "Pre-built, low-code video chat UI powered by Zoom Video SDK."